A site reliability engineer lets Claude Code run long cleanup tasks in auto mode, the permission mode that uses a classifier. Before extending that to his team, he asks what protects against a recursive delete aimed at an unknown path, edits to the session record, or an approval nobody gave.

Claude Code 2.1.205 added a safeguard for each. An auto mode rule blocks tampering with session transcript files. Auto mode also asks before running `rm -rf` on a variable it can't resolve from context, so he is prompted when the target of such a delete is unknown.

The third change concerns background tasks. Their notifications now state explicitly that no human input has occurred. The purpose is to prevent fabricated in-transcript approvals from being acted on, which is the case he worried about.